A flow in which a Claude app reads an image and generates a file is easier to review when both appear directly in the claude-api skill's eval report. Getting there starts with saving each artifact as a sidecar file. The reference to the input image is then placed on the case's `results.jsonl` row, and the reference to the generated file is placed on the relevant turn of the transcript in `traces/<id>_rep<k>.json`. In both places the reference uses the structured slot named `attachments`.